**Tool definitions you didn't write still count as input**

Input tokens for a model request can include tool definitions that your code never supplied. In Claude Managed Agents (beta), this happens when a session is created with `async_tools` set to `{"type": "enabled"}`, the setting that lets an agent continue working while tool calls run. The server then provides a script-starting tool and a waiting tool, and every model request counts the definitions of that pair as input tokens.